A gardening-advice app routes easy and hard questions to different Claude models. For a review of September's first week, the developer wants one line per model per day, without building a counter.

In Python, the Usage and Cost Analytics API (beta) produces that through the Anthropic SDK:

```python
client = anthropic.Anthropic()

rows = client.beta.organization.analytics.usage.list(
    starting_at="2026-09-01T00:00:00Z",
    ending_at="2026-09-08T00:00:00Z",
    time_bucket_width="1d",
    group_by=["model"],
    limit=10,
)

for row in rows:
    print(f"{row.starting_at} {row.group.model}: {row.usage.total_tokens}")
```

`time_bucket_width="1d"` splits the week into days, and `group_by=["model"]` splits each day by model. Two things about the output may surprise her. A model that went unused on a given day has no row for that day. The lines also arrive with the largest `total_tokens` first, not in date order. The SDK keeps fetching pages, so `limit=10` is just the page size.